`allowed_hosts` determines which hosts the `web_search` and `web_fetch` tools can reach when a Claude Managed Agents environment uses `limited` networking. With no hosts listed, those tools return no page and no search result. List every site that the job reads. Adding a host has a second effect, since a listed host is open to the sandbox as well as to the web tools.